# Fencing third-party content in the commerce-agents reference agents

The GitHub repository anthropics/commerce-agents contains reference shopping and merchant agents, and its commerce-builder plugin for Claude Code includes a skill named commerce-trust-safety. That skill lists the rules the agents enforce in code for third-party content, writes, identity and memory, naming the module for each, and adds two rules for adversarial evals. It is meant to load when handling untrusted tool results, guarding a write tool or scoping what an agent remembers.

The first group of rules concerns the fence, a labelled wrapper around text that came from outside the agent. Every tool result drawn from catalog, review, policy, order, metric, message or web content passes through `Fence.fence_payload` in `commerce_common/fencing.py`. The function NFKC-normalizes the text and removes invisible and control characters. It replaces fence markers, forged turn markers and special tokens, wraps the result in the role's label, and cuts it at `max_fenced_chars`. The executor's `_fenced` applies this to every handler.

Each role has its own label and notice, held as constants: `STOREFRONT_FENCE` in `shopping_agent/fencing.py` and `MERCHANT_FENCE` in `merchant_agent/fencing.py`. The notice appears a single time, in the static prompt, and nothing untrusted goes into it.

Per-request context is fenced as well. The profile, cart, memory facts, page and store context sit inside the same fence, in a system message placed after the user's message, which `build_dynamic_context` in each role's `prompt.py` assembles. Backend context blocks have a cap of their own. One further limit applies to searches: when the model supplies a result count, `clamp_limit` in `commerce_common/execution.py` clamps it to `max_search_results`.